**CAPTCHAs and other human checks**

"CAPTCHAs and other human checks" is a capability in custom roles on Claude Enterprise plans. With it, a member can let Claude try a CAPTCHA, or another check that the user is human, in two places: the built-in browser and Claude in Chrome, the extension that lets Claude browse and act on web pages. Granting the capability doesn't make the attempt automatic, because Claude asks the user for permission first.